A contributor who finds a bug inside generated code might worry that the next regeneration will erase any hand-made fix. In the official C# SDK for the Claude API, that does not happen: fresh generator output arrives through a git merge, so custom edits survive, and an overlap shows up as an ordinary merge conflict. For this reason the CLAUDE.md of anthropics/anthropic-sdk-csharp says the repair belongs in the file where the code lives, even when that file is a generated one.